**`refresh_token` and `refresh_token_expires_in` for sign-in with Claude**

`refresh_token` is the token response field holding the credential that an app later sends to get new tokens. With signing in with Claude, a beta service on Claude Platform, it is returned only when the sign-in included the `offline_access` scope. Its companion field, `refresh_token_expires_in`, states the number of seconds until the refresh token expires. Whenever the response has no `refresh_token`, `refresh_token_expires_in` is absent as well.